# Worked example: a CICS module that cannot run locally

Suppose a team runs `modernize-transform`, from the Code Modernization plugin in Anthropic's claude-plugins-official repository, on a COBOL module that uses CICS. The command's instructions shape the run as follows.

Claude tries a syntax-only compile, and it fails. The failure does not block the work, because the legacy stack is advisory: CICS and IMS programs have no local translator, and their real runtime is a mainframe.

Running old and new code together is now ruled out. The tests assert against recorded traces and golden-master fixtures, which are real production outputs, captured reports and examples confirmed by a subject-matter expert. Both the plan and `TRANSFORMATION_NOTES.md` carry the disclosure "equivalence is trace-based; legacy was not executable here", which tells reviewers how strong the proof is. If one recorded response holds a session cookie, it is treated like a token or password: replaced with a fixed fake value before anything is saved, and never printed.

Next, suppose `analysis/$system/RULE_REVIEWS.json` marks one of the module's rules from `BUSINESS_RULES.md` as `wrong`. That rule is not pinned as the oracle (the standard for expected results). Claude takes the correct behavior from the reviewer's note, or asks when the note is silent. A P0 rule marked `discuss` would have to be settled at the plan gate before any code.

After the plan and tests are approved, the implementation goes in `modernized/$system/$module/src/main/`. COBOL paragraphs are not mirrored as methods, and a name like `WS-TEMP-AMT-X` is not kept. The code follows the specification and uses the target's idioms, such as records, streams, injection and proper error types, with a short comment linking each class to its rule IDs.